# The 4D framework and the educator's question

The AI Fluency Framework, by Rick Dakan and Joseph Feller, is organized around four terms known as the 4Ds: Delegation, Description, Discernment, and Diligence. The Claude Academy course "AI Fluency for educators" is based on this framework and explains how each of the four applies to teaching practice.

One question drives the course: how can I apply this framework to my personal teaching practice? Its answer casts AI as a thinking partner. In that role AI helps an educator enhance course design, create coherent learning materials, and develop authentic assessments. While doing this work, the educator also models responsible AI collaboration for students.

The material comes in two parts, each with 2 lessons. The first, "Introduction and AI Fluency Framework", gives a summary of Delegation, Description, Discernment, and Diligence applied to student contexts. The second, "AI Fluency applications for educators", turns the 4D framework toward course design and learning materials.

The framework's authors also helped make the course. It resulted from a long partnership between Anthropic and the two professors: Dakan is at Ringling College of Art and Design, and Feller is at University College Cork. It builds on their experience training fellow educators and teaching the framework to their own students. Ireland's Higher Education Authority supported the work in part, through the National Forum for the Enhancement of Teaching and Learning.